When Claude Haiku 4.5 receives a 3-megapixel image of 2000x1500 px, it works from a 1269x952 px version that takes 1,564 visual tokens (patches of 28×28 pixels). A Claude 4.7 or later model would skip the resize and spend 3,888 tokens under its high-resolution limits. The difference arises because Claude Haiku 4.5 allows at most 1,568 px along the longer side and 1,568 visual tokens for one image. Those limits are shared by all Claude models other than Claude 4.7 and later, and they define the standard tier.